The `bash` tool, custom tools and MCP servers are the routes by which a `read_only` memory store's local copy can change in a self-hosted Claude Managed Agents sandbox (beta). Closing them takes two steps together. Disable `bash` for the agent, and do not give the agent any custom tool or MCP server that writes to the sandbox's filesystem. The store is then protected from local modification as well as from upload.